The Migma email marketing plugin for Claude has tools for campaigns, editing and export. Its campaign tools include `migma_create_campaign`, `migma_cancel_campaign` and `migma_archive_campaign`. It also lists `migma_edit_email` and `migma_add_knowledge_base`. The export tools include two named for file formats, `migma_export_html` and `migma_export_pdf`, and three named for platforms: `migma_export_klaviyo`, `migma_export_mailchimp` and `migma_export_hubspot`.